**Streaming `tool_use` content blocks in the Claude API**

When a Claude API response is streamed, `tool_use` content blocks arrive as partial JSON strings carried in `content_block_delta` events, according to the evaluation set of the Claude Cookbook guide "Retrieval augmented generation" (July 2, 2024). The client accumulates those deltas as they come in. It parses the JSON after it receives the `content_block_stop` event. Pydantic and the SDK helpers are the two parsing options named.